**Picking out agent messages from Managed Agents events in Ruby**

To find out whether a beta Managed Agents event is an agent message, Claude Ruby SDK v2 (API version `2026-10-21`) compares its type with a symbol. Required fields with a single possible value became constants, matching `Anthropic::TextBlockParam`, and their enum constants disappeared. Optional fields were spared, so `Anthropic::Beta::BetaManagedAgentsGlobToolConfigParams` retains the enum for its `type`. The rewrite replaces `Type::AGENT_MESSAGE` with `:"agent.message"`:

```ruby
# Before
event.type == Anthropic::Beta::Sessions::BetaManagedAgentsAgentMessageEvent::Type::AGENT_MESSAGE

# After
event.type == :"agent.message"
```